To make sure generated text keeps its mark on Claude Opus 4.5, send Claude API requests with no `top_p`, no `top_k` and no `temperature`. The same step applies on Claude Sonnet 4.5, Claude Haiku 4.5, Claude Opus 4.6, Claude Sonnet 4.6 and Claude Opus 3 (model access on request). Leaving out these sampling parameters is how a developer avoids the risk of losing Anthropic's text watermark, which output might lack when any one of them has a non-default value.